**What is Sazabi? I saw it in the Claude marketplace.**

Sazabi is an AI-native observability and security platform, and it is listed in the Claude marketplace with a connector. A connector here is the integration that links Claude to the Sazabi service. Observability refers to understanding what a running system is doing from data such as its logs. Once the Sazabi connector is added, a user can do three things without leaving Claude: search production logs, investigate reliability and security issues, and get the root causes of those issues. The listing has an "Add to Claude" link for adding the connector.